# Decision guide: which Claude Code theme token colors the input box and mode indicators?

In a Claude Code custom theme (a JSON file in `~/.claude/themes/`), you change a color by adding its token name to `overrides`. Around the prompt, the right token depends on what is active at the moment you want to recolor.

| What you see | Token to override |
| :- | :- |
| The input box border | `promptBorder` |
| The border while a `!` shell command is being entered | `bashBorder` |
| The plan mode accent, or plan messages | `planMode` |
| The accept-edits mode accent | `autoAccept` |
| The auto mode indicator | `warning` |
| The indicator for an IDE connection | `ide` |
| The fast mode indicator | `fastMode` |
| The `ultracode` tag on the border while ultracode is on | `effortUltra` |

Two rows deserve a second look. Despite its name, `autoAccept` belongs to accept-edits mode, and the auto mode indicator takes its color from `warning`. Because `warning` is a status token, changing it also recolors warnings and caution messages. The other three status tokens are `success` for success messages and passing checks, `error` for error messages and failures, and `merged` for merged pull request status.

`effortUltra` is also separate from the coloring of `ultrathink`. When that word can raise the effort of a turn, Claude Code draws it in the prompt input as a seven-color rainbow gradient. To restyle the gradient, override `rainbow_<color>` and `rainbow_<color>_shimmer`, with `<color>` being `red`, `orange`, `yellow`, `green`, `blue`, `indigo`, or `violet`.